**Q: I've heard Praxis AI pays for Claude by usage through Amazon Bedrock. Is that so, and did it change what the engineers worked on?**

That is correct. Anthropic's case study on Praxis AI says Amazon Bedrock's pay-as-you-go pricing model optimizes token costs as usage grows and reduces infrastructure management overhead. It adds that this efficiency freed Praxis to focus on innovation. CEO David James Clarke IV said the agility allowed the Praxis AI engineering team to concentrate on application-level innovation, and he named the kinds of features they released: multi-agent workflows, real-time conversational voice, proactive trigger APIs and data insight dashboards.